**Primary Owner role in Claude HIPAA enablement**

The Primary Owner of a Claude Enterprise organization is the only person who can accept the Business Associate Agreement (BAA) and enable HIPAA. Other Owners and Admins can't complete the flow on the organization's behalf. An admin who isn't the Primary Owner needs to ask the Primary Owner to sign in and complete enablement.